A pattern check in a ticket-resale site's build script rejects any model name containing `@` or `:`, treating those characters as typos. It has just blocked a release of the site's listing-description writer, which uses Claude Haiku 4.5.

The names were correct and the check is too strict. Three cloud platforms identify Claude Haiku 4.5 with a dated ID, each in its own format:

- Amazon Bedrock (bedrock-runtime): `global.anthropic.claude-haiku-4-5-20251001-v1:0`
- Claude Models on Google Cloud (Google managed): `claude-haiku-4-5@20251001`
- Claude Models on Google Cloud (Anthropic managed): `claude-haiku-4-5-20251001`

The two Google Cloud offerings differ by one character, an `@` versus a hyphen before `20251001`. The Anthropic managed form matches the Claude API's own ID. The `bedrock-runtime` endpoint is the one serving the InvokeModel and Converse APIs. An allowlist of exact strings per platform serves the script better than a pattern.